The competitive-brief skill in Anthropic's marketing plugin, which researches competitors and produces a positioning and messaging comparison, gives Claude two instructions for delivering its result. Claude is to present the full competitive brief with clear formatting. It is also to note the date of the research, so that the user knows how fresh the data in the brief is.